Two tool names that refer to Canva, `canva_export_design` and `canva_list_designs`, are found in the tool list of a Claude marketplace plugin made for agencies and community managers. Four further entries in that list are `hours_summary`, `get_work_order`, `get_connections` and `get_brand`. The plugin that includes all of them is Abency, used to manage an agency's brands from Claude in natural language.